**I distilled our preserved-thinking captures into a small eval set. Since it's derived rather than raw, can that go in git? And can I run the scripts anywhere?**

No to both. Captures are the raw Claude API request bodies recorded to find out why models with preserved thinking, such as Claude Fable 5.1, lose earlier reasoning. They hold real end-user conversations, and an eval set built from them falls under the same rule as the captures: never commit it.

Where you run things matters too. `drop_block_probe.py`, which replays captured requests against the API, and `prefix_diff.py`, which compares consecutive request bodies, both work on that user data. Run them only on a machine that is allowed to hold it, and delete the captures when you are done.